`policy_categories` in a Safety Case response lists the kinds of misuse that a reviewer confirmed under Enterprise Frontier Safeguards (EFS) on Amazon Bedrock. A Safety Case is a report of possible misuse found by automated review. When the misuse is real, the response sets `"determination": "violation"` and copies the confirmed categories from the Case, four at most. The category `other` serves when none of them fits:

```json
{
  "schema_version": 1,
  "case_id": "<id from the Case file>",
  "submitted_at": "2026-12-17T19:12:40Z",
  "determination": "violation",
  "policy_categories": ["other"],
  "verdicts": []
}
```